Remote MCP servers connect to a Console-built agent through the MCP servers field of the Claude Managed Agents builder, which is in beta. The developer adds each server by its URL and authenticates the agent so that it can take action on the developer's behalf. In the Tools field of the Claude Console builder, MCP tools then extend the agent's capabilities along with the pre-built agent toolset.